Claude Models on Google Cloud (Anthropic managed) supports web fetch, the tool Claude uses to retrieve webpages and PDF documents, for all models. The tool is reachable through the Messages API and through Managed Agents. A Messages API request enables it with a `web_fetch` entry in `tools`. A managed agent has it on by default once the agent toolset is added; domain lists (with no paths) and `max_content_tokens` go on the toolset's `web_fetch` entry, while `max_uses`, `citations` and `cache_control` are not available.